# Troubleshooting: a Claude project shows no Delete option

**Symptom.** You want to delete a project in the Claude apps, but the option to delete it doesn't appear.

**What to check.** See whether the project is archived. Archived projects can't be deleted, and the delete option only shows up once the project has been unarchived.

**How to tell.** Open the Projects page at claude.ai/projects. Archived projects sit at the bottom of the main projects list and are available in the archived projects tab. Being able to open a project's chats doesn't show that it is active, since conversations in archived projects stay accessible.

**Fix, part one: unarchive.** Either route works:

- In the archived projects tab, locate the project, click the three dots ("..." button) in the upper right corner, and select "Unarchive."
- Open the archived project, click the three dots in the upper right corner, and confirm that you want to unarchive it.

**Fix, part two: delete.** With the project active again, pick one of two starting points:

- On the Projects page, locate the project, click the three dots ("..." button) on its upper right corner, select "Delete," and click "Yes, delete" in the pop-up.
- Inside the project, click the three dots next to the star, select "Delete," and click "Yes, delete" in the pop-up.